**A non-ASCII character should not crash the comparison**

Comparing signatures as `str` in Python raises an exception when the input has non-ASCII characters, so an Inference hooks verifier hands bytes to the constant-time function:

```python
hmac.compare_digest(expected, candidate.encode())
```

Here `expected` is the `v1,<base64>` value that the AI security server computed, and `candidate` is one value that came with the request. There may be several candidates, space-separated and encoded with the standard base64 alphabet, and a single match is grounds to accept. They arrive in the `webhook-signature` header. Inference hooks are limited to Claude Enterprise organizations, whose server answers Anthropic with allow or deny.